**Q: Got "Can't restart while work is running or Remote Control is connected" in Claude Code. Have I lost my session?**

No. The message means Claude Code did not perform the restart, and your session carries on exactly as it was before. The remedy is written in the message itself, so read it through and follow what it says.

Don't confuse this with `Claude Code couldn't restart`, a different error in which Claude Code attempted to restart itself, failed to start the new process, and exited with status 1. With `Can't restart while work is running or Remote Control is connected`, you're still in your running session.